A connection from Claude Code to an internal build server keeps failing, and Meera, who maintains the server, has two questions. Was a certificate authority supplied for checking her server's certificate, and was a client certificate chosen for the connection?

Her server is an agent proxy destination, meaning a server to which a rule can send a session's allowed outbound requests in place of the host each request names. The Compliance API feed at GET `/v1/compliance/activities` answers both questions as of creation, in the `ccr_agent_proxy_destination_created` activity.

The boolean `custom_ca_configured` tells her whether a certificate authority bundle is configured on the destination for checking its server certificate. The optional `client_tls_credential_id`, such as "apc_01HX...", names the managed credential presented as the client certificate when connecting to the destination. If that field is unset, no client certificate is presented.